`created_at` is a read-only String on each workspace returned by `anthropic_beta_claude_tag_slack_workspaces`, a data source in the Anthropic Terraform provider (public beta). It gives the time the Slack workspace was set up in Claude Tag, whichever route was used to set it up. The value is tied to the workspace's `id`, the identifier starting with `slws_`: as long as `id` does not change, `created_at` does not change either.